A chain of veterinary clinics runs Claude Enterprise with one parent organization and a linked organization for each region. Oren, who maintains the chain's IT scripts, wants to see how Claude is set up, and his first plan is to ask once about the parent and be done.

The Compliance API's Get effective organization settings endpoint, `GET /v1/compliance/organizations/{org_uuid}/settings`, works at a different level. It reads the settings in force for one linked organization under the parent, and the parent organization itself is not a valid target.

Oren therefore lists the regions with `GET /v1/compliance/organizations`, takes each record's `uuid`, and makes one settings request per region. His Compliance Access Key needs the `read:compliance_org_data` scope, and a key that covers the parent reaches every linked organization. The settings endpoint is enabled per parent organization, separately from the rest of the Compliance API.